**Q: I assumed I could pull the webhook signing secret out of `anthropic_beta_organization_webhook` as an attribute. Isn't it in Terraform somewhere?**

No. In the Anthropic Terraform provider, the signing secret of an organization webhook endpoint is not an attribute of `anthropic_beta_organization_webhook`, so Terraform does not store it. You get the secret from the API. Once the endpoint has been created, regenerate the secret with this call, putting the resource's `id` in place of `{webhook_endpoint_id}`:

```
POST /v1/organizations/webhooks/{webhook_endpoint_id}/regenerate_signing_secret
```

Store the value that the call returns. Your receiver needs it to verify the signed requests delivered to the endpoint's HTTPS URL, and it cannot verify them until the secret is regenerated and stored.